A translation service has an automated test asserting that the size measured before a request equals the size reported after it. Now and then the test fails by a handful of tokens, and the developer suspects a bug in how the request is assembled.

A small gap does not by itself point to a bug. The `input_tokens` value returned by the Claude API's token counting endpoint, `messages/count_tokens`, is an estimate. In some cases the actual number of input tokens used when creating the message differs by a small amount. A test demanding exact equality is stricter than what the endpoint offers, so the developer should allow a tolerance. The same reasoning applies to the service's length cutoff: when documents are trimmed to fit a target using the counted figure, a little headroom absorbs the difference.